Deployment budgets extend spend caps to scheduled deployments in Claude Managed Agents. The budget that a deployment carries is copied onto each session that the deployment fires. Its update rules differ from those of a session budget: a deployment's budget can be cleared and later added again, whereas a budget removed from an individual session can never be re-added.